Starting a valuation without a financial model results in incomplete work, and for that reason Anthropic's initiating-coverage skill forbids placeholder valuations. When the model from Task 2 (Financial Modeling) has not been finished, the skill's instructions have Claude halt at once and tell the user that Task 2 comes first, with no attempt to carry on. This prerequisite guards Task 3 (Valuation Analysis) of the skill, which sits in the equity-research vertical plugin of the GitHub repository anthropics/financial-services.